Keeping each end user's memories separate is a matter of giving each user a store of their own, which is the pattern named in the README of the docker-memory demo in Anthropic's claude-quickstarts repository. A session given another `memory_store_id` starts blank, and the original store's sessions never see that store. For sessions that may read a store but never write to it, the file tools block writes under the mount when it is attached with `access: read_only`.